**Q: I've avoided moving my cache marker between turns because I assumed the Claude API would then write my entire huge prompt to the cache again. Isn't that what happens?**

No. When the prompt caching breakpoint (the `cache_control` marker) moves to the latest user message on each turn, only the newly added conversation content is written. The earlier prompt is read from the cache. In the Claude Cookbook's multi-turn example (August 14, 2024, claude-sonnet-4-5), turn 1 wrote 187,360 tokens, while turns 2, 3 and 4 wrote just 36, 258 and 305. That example also kept a breakpoint on the system prompt. In Python, the newest user turn, with its text in `question`, looks like this:

```python
{"role": "user", "content": [
    {"type": "text", "text": question, "cache_control": {"type": "ephemeral"}}
]}
```